`mongodb-qe-size-estimation` is a skill in the MongoDB Atlas (Managed MCP) plugin for Claude. The "qe" in its name matches QE, the abbreviation for Queryable Encryption. For collections that have Queryable Encryption enabled, the skill estimates how encrypting fields affects storage and memory. Its description carries a warning: it is not to be used for collections that use Client-Side Field Level Encryption (CSFLE).